"Storage destination" is the Claude Console's term for an External Storage, the record Anthropic keeps of your bucket under Enterprise Frontier Safeguards (beta) customer-owned storage. That feature keeps a workspace's Sealed Safety Data in a bucket in your own cloud account. For Google Cloud Storage, registering a bucket through the Admin API creates this record. Registration leaves Google Cloud untouched. Its purpose is to tell Anthropic which bucket you plan to use, so the Console can fill in the Terraform commands that create the bucket afterward.